**Collibra in the Claude Marketplace**

Collibra appears in the Claude marketplace as a plugin, under the tagline "Context and control for AI." The plugin is built around Collibra's MCP server, the component that connects AI assistants to an organization's enterprise data intelligence platform. The server offers the assistant a set of named tools for working with that platform.

The marketplace listing describes the server as governance-aware and names three audiences for it: data stewards, analysts and engineers.

One capability is discovery. Users can find and search two kinds of content with natural language: data assets and business glossary terms. The tool list has an entry named for each kind, `discover_data_assets` and `discover_business_glossary`.

The server is not limited to looking things up. According to the listing, it can also create, edit and enrich assets of any type. Five tools have names that refer to this asset work:

- `list_asset_types`
- `get_asset_details`
- `prepare_create_asset`
- `create_asset`
- `edit_asset`

Discovery and asset editing therefore belong to the same plugin. A data steward working through an assistant connected to Collibra could search for an existing asset in ordinary language and then edit or enrich it, or create a new asset of whatever type is needed.